**Q: My understanding is that when a participant leaves a Zoom Video SDK web session, my own code has to clean up their video. Is that correct? And what about arrivals?**

That's correct. The video-sdk/web skill in the Zoom plugin, from Anthropic's knowledge-work-plugins repository, handles departures with the `user-removed` event and calls `stream.detachVideo(payload[0].userId)` to clean up the video element. Note the index: the user ID is read from the first item of the payload. Arrivals fire `user-added`. In that handler, the app calls `client.getAllUser()` and renders video for users whose `bVideoOn` flag, meaning their video is on, is `true`.

```javascript
client.on('user-added', (payload) => {
  const users = client.getAllUser();
  // Render videos for users with bVideoOn === true
});

client.on('user-removed', (payload) => {
  stream.detachVideo(payload[0].userId);
});
```